# Session management in the Claude Agent SDK

An agent shipped as a product has two halves. One half is the agent loop that answers prompts. The other is session management: users want to see the conversation from last Tuesday, return to it, and organize their history. A *session* here is one stored conversation, and its *transcript* is the file that records it.

The Claude Agent SDK handles the storage itself. Every conversation is written to disk as a JSONL transcript. The SDK also ships session management functions that read those transcripts back and organize them, so a developer building a history sidebar has no need to write a transcript parser or walk `~/.claude/projects/` by hand.

The functions cover four jobs:

- **Listing** the past sessions of a project, with pagination and metadata such as branch, title and last-modified time.
- **Reading** the messages of a stored session.
- **Organizing** history by renaming, tagging and filtering sessions.
- **Forking** a session at any point.

These functions work on transcripts that already exist. Either the SDK's `query()` function or the Claude Code CLI must have written them first. A project that has never had a conversation has nothing to list or browse, so a demo of a session browser starts by running a few short conversations.

Anthropic's own tools follow this pattern: it sits behind the session sidebar in Claude Code Desktop and in the VS Code extension. The primitives are not tied to those products. They serve any interface placed on top of the Agent SDK, whether that is a desktop app, an IDE extension or an internal chatbot. In Python, the functions require `claude-agent-sdk` v0.1.51 or later.